**Can you walk me through one pass of the loop in Claude's SDK tool runner, step by step? I'm drawing it on a whiteboard for my team.**

The tool runner is the beta helper in Claude's SDKs that runs tools and handles the request/response cycle for you. Each iteration has four steps, always in this order:

1. The runner sends a request to the Messages API using its current state.
2. It yields Claude's response message to your loop body.
3. Your loop body runs. It can read the message and, if you choose, modify the runner's state before the next API call goes out.
4. Once your loop body returns, the runner checks whether you changed its message history.

Step four is the branch to draw. An untouched history lets the runner append automatically, while a modified one is used as you left it.